`deadline_calculator` is a tool in the Courtroom5 plugin for Claude, which gives civil legal guidance to self-represented litigants. According to the Courtroom5 listing in the Claude marketplace, the tool returns precise procedural deadlines along with "miss-consequences," the consequences of missing those deadlines. Both results are given by state and by court level.